`maxTokens` in Java and PHP and `MaxTokens` in C# and Go are the spellings of the Claude API's `max_tokens` parameter in those languages. Increasing its value carries no rate limit downside. The relevant limit, output tokens per minute (OTPM), is applied in real time and counts nothing except the tokens that the model generates, so the configured number itself is not what gets counted.